**Waiting messages survive a stopped response (Agent SDK)**

Imagine a chat application on the Claude Agent SDK where a user sends a follow-up while Claude is writing, and the application then stops the response before Claude has read that follow-up. The follow-up isn't dropped. It's delivered to Claude when the stopped response finishes with its `error_during_execution` result. An application therefore can't clear already-sent messages from a streaming-input session by stopping a response with `interrupt()`, whether on a `Query` object in TypeScript or a `ClaudeSDKClient` in Python.